An aquarium's feeding-schedule agent is supposed to start daily, and the curator asks for two things by noon: a log of every attempt, and a shorter list of only the ones that went wrong. The developer has a Python shell open and no log files.

Claude Managed Agents (beta) keeps this history as deployment runs, one record per attempt of a scheduled deployment to start a session. The full log shows a session ID for each success and an error type for each failure:

```python
for run in client.beta.deployment_runs.list(
    deployment_id=deployment.id,
):
    print(run.created_at, run.session_id or run.error.type)
```

Adding `has_error=True` filters the list to runs with errors, so the type and message can be printed:

```python
for run in client.beta.deployment_runs.list(
    deployment_id=deployment.id,
    has_error=True,
):
    print(run.created_at, run.error.type, run.error.message)
```

An error `type` such as `session_rate_limited_error` tells the curator why session creation was rejected that day.